A developer building a language-tutoring app has been trying out lesson ideas by chatting with Claude Opus 5 on claude.ai. She likes how the conversations go and wonders what standing instructions the model is given there. Her workaround so far is to ask the model to describe its own setup and paste the answers into a notes file.

She can read the real text instead. Anthropic publishes the system prompt, meaning the background instructions behind the chat, that Claude Opus 5 uses on claude.ai and the Claude apps. It appears in the system prompts release notes on Claude Platform:

https://platform.claude.com/docs/en/release-notes/system-prompts/overview#claude-opus-5

The `#claude-opus-5` anchor at the end of the link points to the entry for this model. The published prompt is the one for claude.ai and the Claude apps, so she should read it with that scope in mind while designing her tutor.